A weather-data startup wants a searchable log of how Claude Code fixed its ingestion scripts. The developer pulls sessions from the Claude Compliance API, and the result is much thinner than the commit history suggests.

How each engineer ran Claude Code explains the shortfall. The Compliance API does not include:

- Usage authenticated with a Claude Console Developer API key.
- Usage run through any cloud platform.
- Usage run in a Claude Code cloud session, which executes on cloud infrastructure instead of the user's machine.

The third case has a condition. The remote session endpoints return a Claude Code cloud session only when it belongs to a project in the new projects experience. The developer should record which route each engineer uses, query the remote session endpoints for cloud sessions in such projects, and label the log as partial for the other routes.